`client.beta.sessions.events.send()` appends an event to a Claude Managed Agents session. In Anthropic's Deal Desk workshop it first appears in TODO 3, in `app/api/steer/[id]/route.ts`, the route that the chat input POSTs to. The handler builds one of two event types from the request body: a `user.message` or a `user.define_outcome`, which declares what done looks like. The first `user.message` that a session receives flips it from idle to running.